A person joining a Claude Team or Enterprise organization can skip the data export if the goal is to carry existing work along. Provided they use one email address for both their personal account and the organization, much of that work can go straight into the organization's workspace. With different addresses this move isn't available, and even with matching ones some content stays behind.